"Isn't that just Bedrock under another name?" asks the reviewer of a pull request for a museum audio-guide app. The author has added a new way to reach Claude through AWS, and the reviewer wants to reuse the Bedrock settings from an older project.

Claude Platform on AWS and Amazon Bedrock are different services. Bedrock is partner-operated, meaning AWS runs it. Its release schedules vary, it offers a subset of features, and its model IDs carry an `anthropic.` prefix. Claude Platform on AWS is operated by Anthropic, matches the first-party Claude API with same-day parity apart from some per-feature exceptions, and takes bare IDs like `claude-opus-5-6`.

The old settings therefore don't carry over as they are. The prefix must go, and the region must be given explicitly: unlike `AnthropicBedrock`, the Claude Platform on AWS client has no `us-east-1` fallback.